Something is landing in the wrong place in a parking garage's reporting tool. Its Go code needs to send the Claude API an undocumented parameter that belongs at the end of the URL, after the question mark, but the developer added it with `option.WithJSONSet()` and it ended up inside the request body.

The Anthropic Go SDK separates the two destinations. `option.WithJSONSet()` writes to a JSON body, and so does calling `SetExtraFields` on a params struct. The part of the URL after the question mark is the query string, and the request option for it is `option.WithQuery()`. The fix is to swap one option for the other. Functions in the `option` package, imported from `github.com/anthropics/anthropic-sdk-go/v2/option`, return a `RequestOption`, which can be given to `anthropic.NewClient` or passed to an individual request after its params.